**Setting `minimumVersion` by hand in `~/.claude/settings.json`**

`minimumVersion` can be typed directly into the Claude Code settings file. Run `claude --version` in your shell and use the number at the beginning of its output as the value. Set `autoUpdatesChannel` to `"stable"` as part of the same edit. This file moves a native installation on 2.1.323 to stable:

```json
{
  "autoUpdatesChannel": "stable",
  "minimumVersion": "2.1.323"
}
```

Claude Code remains on 2.1.323 until the stable channel offers something newer.